**Q: OK, Claude Opus 5.5 won't let me require a tool call. What's the supported pattern, and how do I keep the arguments well formed?**

You have two replacements. The first keeps the tool: let the model choose, and say in the prompt that it should call the tool.

```json
{"tool_choice": {"type": "auto"}}
```

Add `strict: true` when you need the tool's arguments to be valid against its schema. The second replacement is structured outputs. Either one applies to every model that returns a 400 for `tool_choice` of type `any` or `tool` on the Claude API: Claude Fable 5.2 and 5.1, Claude Mythos 5.2 and 5.1, Claude Opus 5.6 and 5.5, and Claude Sonnet 5.6 and 5.5.